**Reading what the agent saw and said**

To debug odd replies from a tutoring agent, Kofi copies session events into a spreadsheet by hand. He would rather read them in his traces.

For Managed Agents sessions, the Claude API's OpenTelemetry `anthropic.session.turn` span, which covers an agent's work for one trigger, has three attributes marked Content. Each is a JSON string that follows an OpenTelemetry schema:

* `gen_ai.system_instructions` (`SystemInstructions` schema) is the system prompt in effect for the turn. It appears only on a thread's first turn.
* `gen_ai.input.messages` (`InputMessages` schema) holds user messages, tool results, `system.message` events, and messages from other threads.
* `gen_ai.output.messages` (`OutputMessages` schema) holds the agent's messages, tool uses, and tool results.

The first two are absent on an advisor thread. Kofi should parse each value as JSON and look for the system prompt on the thread's first turn.